**"Delete project document" (Claude Compliance API)**

"Delete project document" is the Claude Compliance API endpoint that deletes a project document for compliance purposes. It uses the HTTP `DELETE` method, and the document to remove is named in the `{document_id}` path segment:

```
DELETE /v1/compliance/apps/projects/documents/{document_id}
```

The same path, when called with `GET`, returns the document's content, so the method determines whether the document is read or deleted.